A systems administrator at a publishing house runs a pilot and a production rollout of Claude for M365 through an LLM gateway. Both send traces to one OpenTelemetry collector, and he cannot tell them apart. Every production user needs the same label.

The manifest is the channel for a value shared by everyone. He adds `otlp_resource_attributes`, the key that puts custom attributes on every span and log record sent to the collector, to the taskpane URL already in the manifest. The manifest XML requires `&` to be written as `&amp;`:

```text
https://pivot.claude.ai/?gateway=1&amp;m=excel3p-1.0.0.1&amp;otlp_endpoint=https://otel-collector.example.com&amp;otlp_resource_attributes=deployment.environment=prod
```

Position in the URL matters. The browser sends any value after `?` to `pivot.claude.ai` each time the add-in loads, so the key belongs after `#` if a value names a person or team. The add-in ignores the key when users sign in with a Claude account.